**The identity check in the QuickDesign UGC video pipeline**

The identity check is a step that the QuickDesign UGC video pipeline places between editing a reference image and generating video from it. After nano-banana-2 produces an edited reference, Claude is told to verify that the person's identity has been preserved before it submits the video segment. If the face drifted, Claude re-generates the edit. The pipeline is the quickdesign plugin's method (in anthropics/claude-plugins-community) for producing talking-avatar videos from segments rendered with Seedance 2.0 reference-to-video.